Developers at a travel startup connect Claude Code to whatever outside tool servers they come across, and the integrations lead tracks the approved ones in a spreadsheet. She would like the approved list to have real effect, and she wants every developer to have the company's internal servers without manual setup.

Claude Code provides MCP server control for administrators. MCP servers are the integrations that users add or connect to. The control serves three purposes: restricting which servers users can add or connect to, deploying a fixed set, or giving every user remote servers alongside their own.

The managed settings keys are `allowedMcpServers`, `deniedMcpServers`, `allowManagedMcpServersOnly` and `managedMcpServers`. A deployed `managed-mcp.json` file is another option. Managed settings take precedence over local developer configuration, so her list moves from the spreadsheet into policy delivered by the Claude admin console, MDM, or a file on disk.